# How to load a backlog of notes and files into a new Managed Agents session

Suppose a support tool has gathered analyst notes and attachments about one incident, and an agent in Claude Managed Agents should receive them as it starts. The `initial_events` array on session creation can carry them, within limits worth checking before the request goes out.

**Step 1: convert each note to an accepted type.** A session takes just two kinds of event at creation, `user.message` and `user.define_outcome`. Notes become `user.message` events. Standing instructions cannot travel as `system.message`; a scheduled deployment's `initial_events` accepts that type, but a session's does not.

**Step 2: count the events.** The array holds 50 at most. With 70 notes, combine related ones into fewer messages.

**Step 3: count the files.** Add up the file-sourced `document` content blocks over every event. A total above 100 returns 400, however they are distributed.

**Step 4: measure the body.** A request larger than 32 MB returns 413.

**Step 5: check any outcome.** If the batch includes a `user.define_outcome`, it needs a `rubric`, and there can be only one. Either mistake returns 400.

**Step 6: handle failure as total.** The platform does not keep the valid events and drop the faulty one. One failing event rejects the request, and no session comes into being. The tool therefore has no partial session to clean up or resume. It corrects the list and submits the create request again, and it marks notes as delivered only after a create call succeeds.